**Q: I'm new to this and a little nervous. If I push `v1.0.0` for my npm-based MCP server, does the GitHub Actions workflow just add a registry entry, or does it do more?**

It does more than that. With the example GitHub Actions workflow for an npm-based server, pushing a version tag sets off four things in order:

1. It runs your tests (`npm run test --if-present`).
2. It builds the package (`npm run build --if-present`).
3. It publishes the package to npm (`npm publish`).
4. It publishes the server to the MCP Registry (`./mcp-publisher publish`).

So a single tag push releases both the npm package and the registry entry, with npm going first. The `mcp-publisher` tool is the command-line program that handles the registry step. Keep in mind that the MCP Registry is in preview, so breaking changes or data resets may occur before general availability.